**Two ways to tell Claude precisely what you want**

A prompt writer can describe the traits that Claude's finished answer must have, or can lay out a sequence of actions for Claude to carry out. Listing the desired traits is known as giving quality guidelines, and spelling out the sequence is known as giving process steps. According to the Claude with Amazon Bedrock course on Claude Academy, these are the two principal routes to a specific prompt, and they frequently appear in combination in professional applications.